"Trusted Regulatory Answers, by Insira" is the tagline on a connector listing in the Claude marketplace at claude.com. That listing belongs to Cortellis Regulatory Intelligence, which Insira offers so that Claude can work with the company's regulatory content. The listing page includes an "Add to Claude" link and refers to the connector as the Cortellis Regulatory MCP.